# Code Review: Skill Version Lookup on Claude Platform on AWS

A teammate submitted this script to fetch one version of a skill through Get Skill Version, a method of the beta Skills API, on Claude Platform on AWS:

```bash
curl https://aws-external-anthropic.$AWS_REGION.api.aws/v1/skills/$SKILL_ID/versions/$VERSION \
    -H 'anthropic-version: 2026-10-21' \
    -H "Authorization: Bearer $ANTHROPIC_API_KEY"
```

**Comment 1: authentication.** The host is correct for AWS, but the credentials follow the direct Claude API pattern. On Claude Platform on AWS the request is signed with AWS SigV4, using the access key pair and the session token.

**Comment 2: workspace.** The AWS form of this call also names a workspace. The `anthropic-workspace-id` header is a string and is one of three optional headers the endpoint accepts, alongside `anthropic-version` (also a string) and `anthropic-beta` (an array of AnthropicBeta values). Please include it here as the AWS request does.

Suggested replacement:

```bash
curl https://aws-external-anthropic.$AWS_REGION.api.aws/v1/skills/$SKILL_ID/versions/$VERSION \
    -H 'anthropic-version: 2026-10-21' \
    --aws-sigv4 "aws:amz:$AWS_REGION:aws-external-anthropic" \
    --user "$AWS_ACCESS_KEY_ID:$AWS_SECRET_ACCESS_KEY" \
    -H "x-amz-security-token: $AWS_SESSION_TOKEN" \
    -H "anthropic-workspace-id: $ANTHROPIC_AWS_WORKSPACE_ID"
```

`$AWS_REGION` appears twice, once in the hostname and once in the `--aws-sigv4` argument.

**Comment 3: error handling.** The script does nothing with failures. Get Skill Version can answer with `organization_on_hold` or `claude_code_key_creator_not_member`, each under HTTP status 400, in addition to the general HTTP errors that every method can produce. Log the field `error.details.error_code` from the response body, since that is where the specific code is reported and the status number is identical for both.